**The `seps/` directory in the MCP repository**

`seps/` is the directory of the modelcontextprotocol/modelcontextprotocol repository on GitHub where the files of Model Context Protocol (MCP) Specification Enhancement Proposals (SEPs) live. A SEP is a design document that specifies a feature or process and explains its rationale. The git history of each file in the directory is the record of that proposal. The directory also holds the template, `seps/TEMPLATE.md`.